**Choosing backup models for an async tool loop**

Check backup models for async tool support before using them in a Claude Messages API loop. The check applies to any request that has the wait tool, a running result (a call still in progress), or a late result (sent in a later request). If your client picks the backup model, that model must support async tools. If the server picks from models that you name, an unsupported one causes a 400 error; those models are the entries in `fallbacks`.